Two infrastructure engineers want Claude's command-line sessions linked to their editor, so that diffs open in VS Code and Claude can read its errors and warnings. Anders works in the terminal inside VS Code, while Mei keeps a separate terminal app on her second monitor.

How the Claude Code CLI connects to the Claude Code VS Code extension depends on the terminal. Both engineers need the extension and the standalone CLI installed.

Anders opens VS Code's integrated terminal with `` Ctrl+` `` and runs `claude`. The CLI connects to the extension automatically.

Mei's external terminal takes three steps. She runs `claude` in the folder that's open in VS Code, types `/ide`, and selects VS Code.